A genealogy app already listens to its research agent's live output to show messages as they arrive. For the spend figure, though, the developer added a second loop that re-requests the session over and over.

That loop can go. In Claude Managed Agents (beta), the `session.usage` event delivers the session's cumulative totals on the stream that the app is already reading, and the same event is kept in the event history. Its snapshot contains the `usage` object, with token counts, `list_cost`, `active_seconds` and `server_tool_use`, and it also contains the session's `budget` if the session has one. C# and Go call these `Usage` and `Budget`.

The event follows idle transitions, not a timer: one is emitted right before the session goes idle, whatever the stop reason, and one when a thread pauses at a session budget.